**Two event families in my stream, `agent.*` and `span.outcome_evaluation_*`. What's the split?**

First week with Claude Managed Agents, and I can't work out which handler should get what.

**Answer:** One family describes the worker and the other describes the review. On the Managed Agents (beta) event stream, `agent.*` events, such as messages and tool use, show the agent's progress toward the outcome, the end result you defined with a rubric.

The `span.outcome_evaluation_*` events cover grading. They show how many iteration loops have run and the feedback process of the grader, which evaluates the artifact against the rubric. Only outcome-oriented sessions emit them, so a session with no outcome defined won't give your grading handler anything to process.